**If I connect Gmail, the /oc-status emails land in my Drafts folder, and if the connection is down I still get files. Is that right?**

Yes. When the Gmail draft-creation MCP server is authenticated, the `/oc-status` skill in the litigation-legal plugin of Anthropic's claude-for-legal repository tells Claude to create one Gmail draft per matter, with `to`, `from`, `subject` and `body` filled in. Each draft stays in the Drafts folder, and the intended rhythm is that you review and send them Monday morning. If the Gmail MCP is not available, or if it fails, the skill falls back to markdown-only drafts and tells you that it did so.